**Stuck on a Claude 4.5 model for another quarter**

*We can't upgrade models until next quarter. Could I at least modernize the thinking settings now, so the later move is smaller?*

Leave them as they are. Claude 4.5 and earlier models support a single kind of thinking on the Claude API: extended thinking, where the developer sets a budget with `thinking: {type: "enabled", budget_tokens: N}`. Adaptive thinking, which lets Claude determine when and how much to think, isn't available on those models, and the way to get it is to migrate to a more recent model.

Keep `budget_tokens` in your requests until that migration. Plan the thinking change together with the upgrade, because if you land on Claude 4.7 or later, a leftover `budget_tokens` produces a 400 error.